**Quiz: predict the result of five Claude Enterprise group requests**

Every request below goes to the Admin API for a Claude Enterprise (claude.ai) organization, using an Enterprise Admin API key that carries `write:rbac_groups`. A `direct` group is one the enterprise created itself, and a `scim` group is one its identity provider provisioned.

1. `POST /v1/organizations/rbac_groups` is about to be sent with a 300-character `name`. Is the name valid?
2. This Python SDK call runs. What does it change?

```python
client.beta.organization.rbac_groups.update(
    "rbac_group_01UvWxYzAbCdEfGhIjKlMn", name="Platform Engineering"
)
```

3. Omar is added to a `direct` group that already contains him.
4. Lena, who belongs to none of the enterprise's organizations, is added to a `direct` group.
5. Theo belongs to the organization but not to the `direct` group, and a request removes him from that group.

**Answers**

1. It is not valid, because a name must run from 1 to 255 characters. With a valid name, the request produces a `direct` group holding no roles and no members.
2. On a `direct` group the name becomes "Platform Engineering". The update endpoint edits `name` and no other field, so roles cannot be attached through it. On a `scim` group the rename returns 400.
3. The response is 400. An add also returns 400 when the target is a `scim` group, whose membership is managed in the identity provider.
4. The response is 404. On an add, that status says the user is outside all of the enterprise's organizations.
5. This is a 404 as well, with a different meaning: on a removal, it says the user is not in that group.